Forty minutes is the session idle timeout in the Zoom plugin's minimal example of joining a Zoom Video SDK session from React Native, and the value is given through `sessionIdleTimeoutMins`. Audio and video each get a nested object in the same join config. The flags `connect: true` and `mute: false` sit inside `audioOptions`, while `localVideoOn: true` sits inside `videoOptions`. The example belongs to the partner-built Zoom plugin for Claude in the anthropics/knowledge-work-plugins repository:

```ts
await zoom.joinSession({
  sessionName: 'my-session',
  token: '<VIDEO_SDK_JWT>',
  userName: 'Mobile User',
  audioOptions: { connect: true, mute: false },
  videoOptions: { localVideoOn: true },
  sessionIdleTimeoutMins: 40,
});
```